When `stop_reason` is `max_tokens` or `model_context_window_exceeded`, the Claude Messages API response is truncated: the first means it reached the request's token limit, and the second means it filled the model's context window. Append a notice so whoever reads the text knows it is incomplete, or continue generating from where it left off. Requests that enable Resumable Messages (beta) follow that feature's own steps instead. In Python:

```python
def handle_truncated_response(response):
    text = next((block.text for block in response.content if block.type == "text"), "")
    if response.stop_reason in ["max_tokens", "model_context_window_exceeded"]:
        if response.stop_reason == "max_tokens":
            note = "[Response truncated due to max_tokens limit]"
        else:
            note = "[Response truncated due to context window limit]"
        return f"{text}\n\n{note}"
    return text
```